The `tools` parameter of `client.messages.count_tokens` in Anthropic's Python SDK takes client tool definitions, each with `name`, `description` and `input_schema`. It is passed along with `model` and `messages`. This Claude API request on `claude-opus-5-6` returns 403 input tokens:

```python
client = anthropic.Anthropic()

response = client.messages.count_tokens(
    model="claude-opus-5-6",
    tools=[
        {
            "name": "get_weather",
            "description": "Get the current weather in a given location",
            "input_schema": {
                "type": "object",
                "properties": {
                    "location": {
                        "type": "string",
                        "description": "The city and state, e.g. San Francisco, CA",
                    }
                },
                "required": ["location"],
            },
        }
    ],
    messages=[{"role": "user", "content": "What's the weather like in San Francisco?"}],
)

print(response.json())
```